To package a Claude skill into a zip file and choose the output directory, pass two arguments to the packaging script: the skill folder first and the output directory second.

```bash
scripts/package_skill.py <path/to/skill-folder> ./dist
```

Here `./dist` is an example output directory. It can be left off, since only the folder path is needed:

```bash
scripts/package_skill.py <path/to/skill-folder>
```

The skill folder is the directory containing the skill's SKILL.md file. Both forms come from the skill-creator guide in the plugin-dev plugin (repository anthropics/claude-plugins-official), which names `package_skill.py` as its packaging script.